The Claude Help Center's list of Anthropic's certifications is about commercial products such as Claude for Work and the Anthropic API. It names a HIPAA-ready configuration (BAA available), ISO 27001:2022, ISO/IEC 42001:2023 and SOC 2 Type I & Type II. Consumer products such as Claude Free, Pro and Max are covered separately. That separate coverage also applies when accounts from those consumer plans use Claude Code.